# A Problem Month and a Calm Month in the Growth Pulse

The output template of the growth-pulse skill (Anthropic's Small Business plugin, GitHub repository anthropics/knowledge-work-plugins) shows two sample July reports with made-up content. Comparing them separates what changes with the data from what stays fixed.

| | Problem month | Calm month |
|---|---|---|
| Opening | "Lead volume is the best it's been all year, and the funnel is losing them at the quote stage." | "Nothing moved much." |
| First action | "Fix quote-stage follow-up." | "Nothing urgent this week." |
| Number of actions | Three | One |

**What differs.** In the problem month the headline names the problem, and the actions are ranked by money, not by ease. Quote-stage follow-up comes first, with a recovery worth ~USD 10,000 that the example calls the largest number on the page. In the calm month, revenue, leads and win rate are all within a few points of June, and the report says so. Its lone item points to referral share, which has grown three months running, as worth a deliberate test next month.

The template tells Claude not to manufacture drama, so a calm month should read calm. Its stated reason is that a pulse inventing three urgent actions every week trains the owner to stop reading it.

**What stays the same.** Either kind of report fits on one page, with the story first, the numbers underneath and the actions at the end. The rule for missing data also applies in both cases: unavailable sources are named once, at the bottom, along with what would fix each one, such as reconnecting a connector whose authorization expired or exporting a campaign CSV for a source that is not connected.